`pages/api/signature.ts` is the Zoom Video SDK signature endpoint in the Next.js Pages Router example of the Zoom plugin, a partner-built Claude plugin in Anthropic's knowledge-work-plugins repository. Its handler is typed with `NextApiRequest` and `NextApiResponse`. Requests other than POST get status 405; a POST has `topic` and `role` read from `req.body` and receives status 200 with the signed JWT.

```typescript
export default function handler(req: NextApiRequest, res: NextApiResponse) {
  if (req.method !== 'POST') {
    return res.status(405).json({ error: 'Method not allowed' });
  }
  const { topic, role } = req.body;
  // ... build and sign the JWT
  res.status(200).json({ signature });
}
```